**Contents of `mcp-tunnel` on a Docker Compose host**

`mcp-tunnel` serves as the working directory for a Claude Enterprise MCP tunnel installed with Docker Compose, and once it exists, the rest of the setup commands run from inside it. It ends up with `.env`, `docker-compose.yaml`, a `data` folder, and a `config` folder that contains `mcp-proxy.yaml` and `tunnel-client.yaml`.

```bash
mkdir -p mcp-tunnel/config && cd mcp-tunnel
```

A host that already runs a tunnel stack from a directory with this name needs a different install name. Using the name twice replaces the running stack's containers and can overwrite its files.